Commercial relationships, whether claims are backed by evidence, privacy, and editorial transparency are the four things one skill looks at in a draft organic Bluesky post. The check happens ahead of publication, which a human carries out. Automations.app includes this review in its Bluesky Posts Skills plugin for Claude as the skill `bluesky-disclosure-and-claims-review`.